To hide long waits, an animation studio's storyboard agent, running on Claude Fable 5, shows artists a spinner and queues their messages until each export ends. The developer would like to drop the queue, but he fears that he must first upgrade the model or change platforms.

Neither step is needed. Async tools in Claude Managed Agents let the agent respond to messages while its tool calls run: the agent writes short scripts that call the tools, and a script waits for the result. Claude Fable 5.2, Claude Fable 5.1, and Claude Fable 5 all support this beta feature on the Claude API, Claude Models on Google Cloud (Anthropic managed), and Claude Platform on AWS.

He sends the beta header `managed-agents-2026-04-01` and sets `async_tools` to `{"type": "enabled"}` at session creation. His client must answer each tool call that waits on it when the event arrives.